**Summarizing risks from a very long lease with Claude. Should I just ask for the risks, or add a step before that?**

Add a step: ask Claude to quote the relevant parts of the lease first, and only then list the risks. This technique, grounding responses in quotes, is recommended for long-document tasks (20k+ tokens) on current Claude models, meaning Claude 4.6 and later and Claude Haiku 4.5. Extracting quotes up front directs Claude's attention to the passages that matter and helps it ignore the remainder of the document.

Placed after the lease text, the request could read:

```text
Find quotes from the lease that relate to the tenant's risks and place them in <quotes> tags. Then, based on those quotes, list the risks in <info> tags.
```